Every new hire at a game studio receives a wiki checklist telling them how to add the studio's plugin repository to Claude Code by hand. Ingrid, who administers developer tooling, would like to delete that step. The repository is hosted on the studio's GitHub Enterprise Server (GHES) instance.

Claude Code managed settings, the organization-wide policy configuration, can pre-register the plugin marketplace for everyone. Ingrid adds it to the `extraKnownMarketplaces` setting, and developers get it without manual setup.

Two details decide whether the entry works. It needs a full git URL, such as `https://github.example.com/platform/claude-plugins.git`, because the `owner/repo` shorthand resolves to github.com. HTTPS is also preferable to SSH, since SSH clones fail on machines that don't already trust the GHES host key. Each developer still needs git access to the GHES host from their machine. GHES support covers Team and Enterprise plans.